**How Claude learns where the login page lives**

Oskar, who develops a connector for a municipal library, keeps looking for a place to tell Claude his login server's address. He assumes someone must enter it by hand.

Nothing about an MCP server is hard-coded in Claude. With lazy authentication, where sign-in starts only after a protected tool call is refused with `401`, Claude discovers the address in two fetches:

1. It requests the `resource_metadata` URL given in the `WWW-Authenticate` header. That URL serves the protected resource metadata, a small RFC 9728 JSON document that names the MCP endpoint as the `resource` and lists the authorization server issuing tokens for it.
2. It requests that authorization server's RFC 8414 metadata, which reveals the `/authorize` and `/token` endpoints.

Oskar's job is to put the correct URL in the header and make both discovery documents available.